**Seven skills in the Masnet plugin. Which one comes first?**

That would be `masnet-primeros-pasos`, whose name means "first steps". Masnet is a Claude plugin for Chile's public procurement, and this skill holds the common rules for working with Masnet from the assistant, along with the first steps of the connection. Its description says to use it before the first query to Masnet in a conversation; the Spanish wording is "Úsela antes de la primera consulta a Masnet en una conversación". The other six skills cover particular workflows, such as tenders, prices and purchase orders.